**`inferenceCredentialHelper` with Amazon Bedrock**

`inferenceCredentialHelper` is a Claude Desktop on 3P configuration key that an administrator sets to an executable. For Amazon Bedrock, that executable prints a bearer token to stdout at runtime. The key is an option for deployments where a long-lived key in the managed profile isn't acceptable, since the token comes from the program's output and need not be distributed in the profile.